After an upgrade, Rashid's admin panel put a green tick next to a tool server that was clearly unreachable. His code treated any name in the `added` list as connected. The panel uses the Claude Agent SDK for TypeScript to set MCP (Model Context Protocol) servers on a session. Version 0.3.257 changed `mcp_set_servers` so that a server whose connection attempt throws is also listed under `added`, with a `failed` row in `mcp_status`. Before that release, such a server appeared only under `errors`. On 0.3.257 or later, being in `added` does not show that the connection worked. Rashid changes the panel to check `errors` and the server's row in `mcp_status`, and to show a warning when that row is `failed`.